The Cypress plugin is a listing in the Claude marketplace on claude.com, at claude.com/marketplace/plugins/cypress. According to its listing, the plugin lets Claude create, update and fix Cypress tests. It also connects Claude to Cypress Cloud, so that Claude can see test results and use that data to manage a test suite. The listing page offers an "Add to Claude" link for the plugin.